A task started on a phone during the morning can be finished on a computer in the afternoon. The conversation and its files are stored in the user's Claude account, and that account is reachable from three places: a web browser, the Claude Desktop app, and the Claude mobile app. Picking up work where it was left off across these devices is how Claude Cowork behaves on Pro, Max, Ultra, Team, and Enterprise plans.